# How to set up the local GitHub connector with an OAuth app in Claude Desktop on third-party inference

The local connector is Claude Desktop's built-in copy of github-mcp-server, which runs as a local process on the device. These steps target github.com.

**Register the app**

1. In your GitHub organization, open **Settings → Developer settings → OAuth Apps → New OAuth App**.
2. Give **Application name** and **Homepage URL** values that users will recognize on the authorization screen.
3. Fill **Authorization callback URL** with any valid URL. GitHub requires the field, although the device flow uses no redirect.
4. After registering, select **Enable Device Flow** and save. Sign-in fails otherwise.
5. Note the **Client ID**. Do not create a client secret, which the device flow doesn't use and Claude Desktop never requests.

**Add the server**

In the in-app configuration window, open **Connectors**, select **Add server**, and choose **GitHub** under **Built-in servers**. Enter the client ID, select **Test this connection** to confirm that the bundled server starts and lists its tools, and select **Save Changes**. The form has no field for OAuth scopes, so set a non-default `scope` through exported JSON or your device-management tool.

If you manage JSON or a plist directly, add this to `managedMcpServers`:

```json
{
  "name": "GitHub",
  "server": "github",
  "clientId": "OAUTH_APP_CLIENT_ID"
}
```

The `name` is a unique display name that users see in connector settings, and `server` must be `github`.

**Open the network**

Beyond the base egress hosts, allow outbound HTTPS from devices to `github.com` for device-flow sign-in and to `api.github.com` for API calls. GitHub data needs no egress to an Anthropic host.